**Writing a Claude Code permission rule as a pattern**

A permission rule for Claude Code's Bash tool can match a pattern of commands, and the variable part may sit anywhere in the rule. `Bash(npm *)` puts it last, `Bash(* install)` puts it first, and `Bash(git * main)` puts it between two fixed words. The `*` in each is a wildcard, and support for using it at any position came with Claude Code 2.1.0.